Several on-call pages can fire close together in Anthropic's "Ship Your First Managed Agent" workshop, and one service may be a victim of another service's incident. The agent records that link in its findings JSON by entering the other page's incident id in the `caused_by_incident` field. In the template that field starts out as `null`:

```json
"caused_by_incident": null
```

Both the field and the rule for setting it come from the `incident-triage-runbook` skill in the anthropics/cwc-workshops GitHub repository.